**Q: I've been building backends for years, and I'm tired of hopping between consoles all day. Which jobs does the Catalyst by Zoho plugin claim to help with?**

The Claude marketplace listing for Catalyst by Zoho names five jobs that the plugin makes easier:

- creating backends
- managing databases and storage
- deploying applications
- automating tasks
- integrating with Zoho and external services

On the console-hopping point, the listing says that these become easier "without switching between multiple tools," with developers using Catalyst services directly from their coding workflow. Catalyst by Zoho is described there as a full-stack development platform. The integration claim covers both Zoho's services and external ones.